**When today's setup is not good enough: a Claude API search, step by step**

Consider a team whose measured latency search, a comparison of many speed changes on an eval, turns up bad news at once: the current Claude API setup misses the quality bar. The configurations below are illustrative, and each is a combination of model, effort and thinking.

**Step 1: replace the baseline.** The team had agreed, together with its decision rules, what to do in this situation. The first job is to find a configuration that clears the bar. Configuration B does, so B serves as the baseline from that point on.

**Step 2: handle two near misses.** Later, configuration C scores slightly under the quality bar, within the noise measured from two identical runs. Configuration D clears the bar comfortably but costs slightly more per task than the limit, also within the noise. These cases get different treatment. C is sent through another pass, and if its point estimate is still inside the noise it will be reported as undecided. D simply counts as within the cost limit.

**Step 3: break a tie.** C stays inside the noise and is marked undecided. D and a further configuration, E, are both faster than B, yet the test for a difference in seconds named in rule 4 cannot tell D from E. Rule 5 then applies three criteria in order:

1. Higher quality.
2. Lower cost.
3. Fewer changes from the baseline.

D and E match on quality, and E is cheaper per task, so E is chosen at the second criterion. Had they matched on cost too, the team would have counted changes from B, the baseline adopted in step 1.